"The verdict is positive, so should I start writing up the claims tonight?" asks a startup founder with no legal training. Her memo from the `/invention-intake` skill, part of the ip-legal plugin in Anthropic's claude-for-legal GitHub repository, reads PURSUE. That verdict means the invention passed the initial screen and warrants a prior-art search and attorney review; it does not mean patentable. The notice that closes the memo for non-lawyers tells her what to do: "If this screen says PURSUE or INVESTIGATE, your next step is not to file or draft claims; it is to share this memo (and the underlying disclosure) with patent counsel." The same instruction covers INVESTIGATE, the verdict given when an open item needs more information or specialist review. In both cases she sends counsel two things, the memo and the invention disclosure it screened.